An agent edits the code of a marina's berth-booking site and pushes branches, and the harbor office now wants changes to arrive as pull requests. A mounted repository in Claude Managed Agents gives only filesystem and git access; generating pull requests also needs GitHub's MCP server.

In Python, `client.beta.agents.create` needs two entries joined by a name. `mcp_servers` declares the server, and an `mcp_toolset` in `tools` points back to it:

```python
agent = client.beta.agents.create(
    name="GitHub Agent",
    model="claude-opus-5-6",
    mcp_servers=[{
        "type": "url",
        "name": "github",
        "url": "https://api.githubcopilot.com/mcp/",
    }],
    tools=[{"type": "mcp_toolset", "mcp_server_name": "github"}],
)
```

The value of `mcp_server_name` repeats the server's `name`, here `"github"`. Only the MCP pair is shown above; editing files also calls for the built-in `agent_toolset_20260401`. No credential appears on the agent, because the GitHub MCP OAuth credential comes from a vault attached at session creation.